`TryPickSucceeded`, `TryPickErrored`, `TryPickCanceled` and `TryPickExpired` are the four methods for inspecting `item.Result` on a batch result in the Anthropic C# SDK. Each matches one outcome of a request in the Claude Message Batches API: success, error, cancellation or expiry. The code below branches on the first two, and the canceled and expired methods are available on the same `item.Result`.

```csharp
if (item.Result.TryPickSucceeded(out var ok))
{
    Console.WriteLine($"{item.CustomID}: succeeded");
}
else if (item.Result.TryPickErrored(out var failed))
{
    Console.WriteLine($"{item.CustomID}: errored");
}
```